After your team writes its findings in a response file, the outcome shows up in the file that requested the investigation. In the Enterprise Frontier Safeguards beta, Anthropic reads the response on a schedule, and if the response is valid, it rewrites the original Safety Case file in your Case bucket. To see that this has happened, fetch the Safety Case file again: its `status.type` field will have the value `closed` where it previously had `open`.